An engineering lead at a mobile game studio manages the company's Claude Enterprise organization. His programmers use Claude Code under a zero data retention (ZDR) arrangement, and he would like the organization to bring its own encryption key as well. A friend who builds on the Claude API told him that he must give up one to get the other.

That warning describes a different product. On Claude Enterprise, an organization can use customer-managed encryption keys (CMEK) and Claude Code ZDR together, so the studio can keep Claude Code ZDR and also use CMEK.

The restriction his friend met applies to Claude Platform, where CMEK and legacy zero data retention (Legacy ZDR) can't share a workspace. There, CMEK encrypts stored data, and Legacy ZDR means that Anthropic doesn't store prompts or responses.